A Java developer who looks for a setter on a Claude API request or response object won't find one, because the Anthropic Java SDK doesn't let these objects change after construction. The way to get a variation is to convert the object back into a builder, adjust it, and build a second object. On most request and response classes, the method that does the conversion is `toBuilder()`, which accompanies the class's builder.